**Turning off default logging for a modern server in the MCP Inspector**

Servers connected under the 2026-07-28 revision of MCP send logs only for requests that opt in, and the MCP Inspector opts in from the start at `debug`. It picks that most verbose level because its job is debugging. When a particular server should begin with no log opt-in, the default can be changed for that server alone, through the per-server setting `modernLogLevel`:

```
modernLogLevel: "off"
```